`attributionProject` is a Claude Code setting that names the group under which a Claude apps gateway logs a developer's spend. It can be set at any settings level. Spell the group exactly as your identity provider (IdP) sends it, including letter case. Where Microsoft Entra ID sends group Object IDs, use the group's Object ID. Gateway replicas and developers' machines need v2.1.327 or later. In a repository's `.claude/settings.json`, this value applies once the developer trusts the folder:

```json
{
  "attributionProject": "payments"
}
```